In a weather dashboard's codebase, Claude Opus 4.6 wraps internal function calls in checks for failures that can't occur and builds a utility class for a conversion used exactly once.

Both habits are forms of overengineering, a tendency of Claude Opus 4.5 and Claude Opus 4.6. Two rules from Anthropic's sample prompt address them:

```text
- Defensive coding: Don't add error handling, fallbacks, or validation for scenarios
that can't happen. Trust internal code and framework guarantees. Only validate at system
boundaries (user input, external APIs).

- Abstractions: Don't create helpers, utilities, or abstractions for one-time
operations. Don't design for hypothetical future requirements. The right amount of
complexity is the minimum needed for the current task.
```

For the dashboard, validation belongs on the city name a user types and on the forecast provider's API responses, since those are system boundaries. The single-use conversion needs no helper class.